**If I set calculation to Manual for a big Claude for M365 job, does that affect just that file? I usually have a few other workbooks open.**

It depends on where you run Excel. In Excel on the desktop, Manual calculation applies to every open workbook, so your other files also stop recalculating automatically. In Excel on the web, the setting applies only to the current workbook.

Manual mode is the calculation option in which formula results stay out of date until you press F9, and it is useful while Claude for M365 makes large formula changes. Be aware that saving in Manual mode can recalculate the workbook. When the work is finished and checked, go to the Formulas tab and select Calculation Options, Automatic.